An engineering undergraduate notices that plenty of classmates tinker with AI projects alone in their dorm rooms, and she would like to give them a place to meet, learn and show their work.

The undergraduate track of Anthropic's Claude campus program covers this goal. Selected undergraduates collaborate with Anthropic to set up and lead a Claude Builder Club, a club for AI builders on their campus. As its leader, she would organize both technical and non-technical workshops featuring Anthropic guest speakers. She would run hackathons and demo nights for student builders, which gives classmates an audience for their projects. She would also share regular updates, tips and resources, such as API credits, with club members. Anthropic aims the track at undergraduates passionate about bringing AI fluency to their campus. The program is closed for Fall 2026.